**Could someone show a working managed settings snippet? I need Claude Desktop's local Code sessions on a different proxy, but our Git server should be reached directly.**

This Claude Code managed settings JSON changes the proxy address and exempts `git.example.com`:

```json
{
  "env": {
    "HTTPS_PROXY": "http://proxy.example.com:8080",
    "HTTP_PROXY": "http://proxy.example.com:8080",
    "NO_PROXY": "localhost,127.0.0.1,::1,.local,git.example.com"
  }
}
```

All three variables are present because changing the address calls for the full set. The first four `NO_PROXY` entries keep local requests off the proxy. Deploy it through MDM or as a file to developers on Claude Desktop v1.44121.0 or later. If a computer has no managed settings yet, also set `parentSettingsBehavior` to `"merge"`. On Windows, a new managed settings file blocks WSL sessions until you allow them.